A federation rule whose audience is `https://api.anthropic.com` differs from the default in the Helm chart for Claude Platform MCP tunnels (research preview), which is the scheme-less `api.anthropic.com`. That mismatch is a tunnel-specific cause of failure when the setup component authenticates to the Tunnels API. Make the chart use the rule's value, scheme included, by changing `api.wif.audience`.